A job that runs once a week may not reveal a missing address until days after IP allowlisting (beta) is enabled for a Claude Platform or Claude Enterprise organization. Checking traffic therefore has to include daily and weekly jobs along with everything else, and any forgotten address should be added to the list. In Claude Enterprise, have people on each network report whether they can still open Claude. For applications, the signal of a missed address is an HTTP 403 response with the error type `permission_error`.